**We trim history ahead of the summary block after each compaction. We're adding async tools to our Claude API agent. Does the trimming still hold up?**

Not in every case. Threshold compaction (beta, `compact-2026-01-12`, edit type `compact_20260112`) normally lets you choose between retaining your full message list and dropping everything before the `compaction` block, because the Messages API ignores that earlier content.

Async tools change this. A tool call may still be in progress at the point where the `compaction` block appears, which makes manual removal risky. The one option that is safe every time is to leave the original messages in your list, append the response with its `compaction` block, and let the API remove the compacted content.